A reconnected Claude Tag authorization server can end up with a different `profile_id` in its tokens, and possibly a different set of places where it applies. This happens when the server can't go back into its earlier bundle and must join another one. The **Organization** bundle is one such case, as are bundles Claude Tag made for a single channel, workspace or connector. The cause is that the connect dialog omits these from its **Access bundle** list, so check the server's bundle before removing it.